The reply from Anthropic's account team lists two states for an agricultural-advice app on Amazon Bedrock: the production AWS account already runs without retention, and a newer account doesn't, although it is linked in the Verification Portal. The developer needs a starting point for each.

For the account that already has zero data retention (ZDR), no opt-in is needed. The developer checks which end customers are eligible and moves all other traffic to an account without ZDR, since ZDR on Amazon Bedrock applies to the whole AWS account. Work then continues at the step **Check the models and set the retention mode**.

To get ZDR on the newer account, the developer begins at **Request access in AWS**. An existing link in the Verification Portal doesn't replace that step.